Anthropic's on-demand webinar "Claude Code Advanced Patterns" teaches how two Claude Code features, subagents and hooks, turn the tool into an orchestrator of multi-step work. Orchestration here means three things: Claude Code runs tasks in parallel, it enforces guardrails, and it chains tool calls together. The webinar's stated aim for this topic is doing these things "without babysitting every step," so that the user does not supervise each action.